# How to give a scripted Claude Code run more web searches

Claude Code caps the number of calls to its WebSearch tool. In non-interactive mode, which you start with `claude -p`, and in the Agent SDK, the cap is counted per turn and not per session.

**1. Work out where your turns begin and end.** A turn runs from a message you send until Claude finishes responding. The limit resets when you send the following message or launch another `claude -p` run. It resets even when the new run picks up an earlier conversation with `--continue` or `--resume`.

**2. Raise the cap if a single turn needs more searches.** Despite the word "session" in its name, `CLAUDE_CODE_MAX_WEB_SEARCHES_PER_SESSION` is the variable to set. Its value must be a positive whole number, and the cap can be raised but never disabled.

```bash
CLAUDE_CODE_MAX_WEB_SEARCHES_PER_SESSION=500 claude -p "Compare open source job queue libraries"
```

**3. Or set a refill rate.** `CLAUDE_CODE_WEB_SEARCH_REFILLS_PER_HOUR` takes a number of calls per hour, such as `50`. The refill of about 100 calls per hour on Claude Code v2.1.290 or later belongs to interactive terminal sessions, so set the variable yourself for a scripted run.

**4. Tell overload apart from the limit.** A search request that hits an overloaded API is a different problem. Claude Code retries such a request with backoff, and the call returns an error result if it still fails.